A site reliability engineer corrected an outdated proxy address in `/etc/environment` on a Linux machine that she uses through SSH sessions in Claude Desktop. Her sessions still fail as they did before the edit.

One step remains. Desktop runs a helper program on the remote machine, and that program has to be stopped so that sessions get a proxy or CA variable changed in a file outside `~/.claude/settings.json`. She quits Desktop and ends the helper program's processes on the remote machine. These actions come from the procedure for removing the helper, but she stops before the step that deletes the `~/.claude/remote/` folder, so the folder stays.

Stopping the helper interrupts running tasks. With a long refactor underway in another session on that machine, she waits for it to finish first.